# Design note: administering Claude Code agent view for a team

**Scope.** Agent view (`claude agents`) is a research preview feature of Claude Code. Its background sessions run under the supervisor, a background service that keeps them working after the terminal closes.

**Disabling the feature.** Setting `disableAgentView` to `true` turns off background agents and agent view entirely:

```json
{ "disableAgentView": true }
```

Setting the `CLAUDE_CODE_DISABLE_AGENT_VIEW` environment variable has the same effect. Managed settings let administrators enforce the choice.

**A symptom with more than one cause.** A developer may report that `claude agents` printed a count and their configured subagents, then exited. That output means agent view is unavailable in that environment. The first step is `claude update`. If the screen still doesn't open afterward, look for a setting or environment variable that has turned it off.

**Separate instances.** Session state lives under the config directory, normally `~/.claude`. Pointing `CLAUDE_CONFIG_DIR` at another directory makes the supervisor use that one, and it then runs as a separate instance with its own set of sessions. When helping someone, first ask which config directory their shell uses.

**Files for support work.** With the default directory, the supervisor logs to `~/.claude/daemon.log`. It records the running background sessions in `~/.claude/daemon/roster.json`, the list it uses to reconnect after a restart.

**Version drift after updates.** The supervisor can be on a different version than the `claude` command when it hasn't yet restarted into an update. `claude daemon status` warns about this and shows both versions, and `claude daemon stop --any` picks up the new one.